**Debugging diary: why my variable held a whole JSON object**

*Morning.* I ran `ant auth login` to authenticate `ant`, the Claude API's CLI. A browser opened on an OAuth flow with the Claude Console. The credentials were then saved locally, and the CLI uses them for its API calls.

*First call.* With the binary installed and signed in, I called the Messages API through the `ant messages create` subcommand. Its three flags name the model, set the max tokens value and supply the message:

```bash
ant messages create \
  --model claude-opus-5-6 \
  --max-tokens 1024 \
  --message '{role: user, content: "Name one prime number."}'
```

*The surprise.* My script captured the output and expected one sentence. It received the full API object instead, with these parts:

- `model`, which read `claude-opus-5-6`
- `id`, an identifier shaped like `msg_01YMmR5XodC5nTqMxLZMKaq6`
- `"type": "message"` and `"role": "assistant"`
- `content`, an array holding a block with `"type": "text"`, whose `text` field carried the answer
- `stop_reason`, here `end_turn`
- `usage`, with `input_tokens` and `output_tokens`

Nothing had failed. `ant messages create` returns the complete response, and the reply text is one nested piece of it.

*The fix.* My reflex was to pipe everything into `jq`. That turned out to be unnecessary, because `ant` includes a `--transform` query that extracts fields from a response. Selecting the part I want happens inside the CLI, and the script has one less tool to depend on.